The "universal pattern" in the Zoom plugin's Meeting SDK Electron architecture guide is a four-step sequence for using the Electron wrapper of the Zoom Meeting SDK:

1. Get the service or controller.
2. Register the event callback or callbacks.
3. Invoke the async action.
4. Handle the callback result or error codes.

The guide belongs to the partner-built Zoom plugin in Anthropic's knowledge-work-plugins GitHub repository.